An `undo_edit` command in a file editing request from Claude, or the tool name `str_replace_editor`, points to the earlier generation of the Text Editor Tool. A handler written for Claude 4 and later checks for `str_replace_based_edit_tool` and covers only four commands (`view`, `str_replace`, `create`, `insert`), so it does not match those requests. The extra command and the shorter name both come with version `text_editor_20250124`, which is the one to supply for Claude models released before Claude 4.